# Help desk runbook: Claude Desktop's SSH sign-in helper on Windows

**Background.** For SSH remote sessions, Claude Desktop uses a helper program that displays the OpenSSH client's prompts. Without a working helper, any sign-in that asks for a password, a one-time code or a key passphrase fails, and the app can't reconnect by itself with a saved password.

**Step 1: read the card title.**

- "This computer won't start Claude's SSH sign-in helper" means that the operating system blocked the helper. Go to step 2.
- "Claude's SSH sign-in helper isn't working on this computer" means that the helper is missing or doesn't work. Go to step 3.

**Step 2: blocked helper.** Allow the helper programs in application control, then ask the user to try again. With Claude Desktop 4.16336.0 or later and `sshTransport` (the setting that picks the SSH client) unset or `auto`, the built-in SSH client connects instead if the app itself can't start the helper.

**Step 3: missing or broken helper.** First tell the user not to uninstall or reset the MSIX package, and don't do it yourself, even if the card says to reinstall. Either action can delete data that is kept in the package. The safe route is to update Claude Desktop or deploy a newer version. When no newer version is available, contact your Anthropic representative.

Then select **View details** and read the `What failed:` line. Two of its values are handled as follows:

- `it is missing`: update Claude Desktop. Reinstalling is the remedy on macOS and Linux only.
- `its token file could not be written`: this Windows message means that the app couldn't write a file under the user's `%TEMP%` folder. Have the user try again.